Prompt caching on Claude Haiku 5.5 has a minimum cacheable prompt length of 512 tokens. The feature writes prompt content to a cache so that it can be read again at a lower price than base input. A prompt sent to `claude-haiku-5-5` must reach 512 tokens to be cacheable, and anything shorter falls below the minimum.